So that a session's next message finds its `/workspace` intact, the OpenShell quickstart for Claude Managed Agents leaves stopped sandboxes in place, and nothing deletes them on its own. Removing them is a manual job to do only when no session is live, and the sandbox logs go with them. The message `required arguments were not provided` is harmless and appears when there is nothing left to delete. The command lists sandboxes by the `app=shs-openshell` selector and deletes them:

```sh
openshell sandbox delete $(openshell sandbox list --selector app=shs-openshell --names)
```